If you ask Claude for an iPhone or iPad widget that shows something like a morning digest, expect ongoing usage: each time the content run happens, it counts against your usage limits, and past them it spends usage credits when those are on. The mechanism behind these runs is a scheduled task, which Claude creates for the widget. Making your own widgets in the Claude app is a beta feature on Pro, Max, and Ultra.